A crossword publisher gets a discount on Claude. Its developer wants to rank models by what they would have cost without that discount, and has been undoing the percentage in a spreadsheet.

That figure is already in each row of `GET /v1/organizations/analytics/cost`, from the beta Usage and Cost Analytics API. `list_amount` is the cost at list prices. `amount` is the cost after discounts and before any credits are applied, so it doesn't shrink when credits are used. Both are decimal strings in cents.

Rows are ranked by `amount` by default, and `order_by` also accepts `list_amount` or `time`. For the undiscounted ranking, request:

```
GET /v1/organizations/analytics/cost?starting_at=2026-09-01T00:00:00Z&ending_at=2026-10-01T00:00:00Z&group_by[]=model&order_by=list_amount
```

Send `anthropic-beta: analytics-usage-cost-2026-08-24` and an `anthropic-version` header with it.